**Remove Federation Rule Workspace (Claude API)**

Remove Federation Rule Workspace is the Claude API endpoint that removes a workspace from a workload identity federation rule. It is a `DELETE` request whose path holds two parameters, `federation_rule_id` for the rule and `workspace_id` for the workspace:

```http
DELETE /v1/organizations/federation_rules/{federation_rule_id}/workspaces/{workspace_id}
```

Calls require an OAuth access token with the `org:admin` scope, and Admin API keys are not accepted.